Claude Code decides whether a session is eligible to fetch server-managed settings before it applies any managed `env` block. Because of that order, an administrator's endpoint-managed value can switch which provider the session uses yet leave the fetch skipped. Pushing the override from the server fails too, since a skipped fetch never delivers it. Neither managed channel's `env` block brings back server-managed delivery once a user's shell exports a non-default `ANTHROPIC_BASE_URL` or a `CLAUDE_CODE_USE_*` variable.